**The `ElicitationResult` hook event in Claude Code**

`ElicitationResult` is a Claude Code hook event that fires after a user responds to an MCP elicitation, which is a request an MCP server sends for input from the user. A hook on this event sees the response before the server does and can observe it, modify it, or block it. The event has one exception: when a hook on the separate `Elicitation` event answers the request itself, Claude Code passes that answer directly to the server and runs no `ElicitationResult` hooks.